**Q: Apart from the planning consult at the start, what else is supposed to send a Claude coding agent back to the advisor?**

Anthropic's suggested timing block for the advisor tool (beta) gives the executor model three further triggers:

- It is stuck: errors recur, the approach isn't converging, or results don't fit.
- It is considering a change of approach.
- It believes the task is complete.

The last trigger has a precondition. Before that call, the executor makes its deliverable durable by writing the file, saving the result or committing the change. An advisor call takes time, and if the session ends while it runs, a durable result persists whereas unwritten work does not.